**Outputs tab and Benchmark tab compared**

The eval viewer of the skill-creator skill, from Anthropic's claude-plugins-official GitHub repository, presents the results of testing a skill in two tabs. Claude prepares the user for both in advance: after it drafts assertions (the pass/fail checks for a test case) and records them in the per-test-case `eval_metadata.json` files and in `evals/evals.json`, it explains that the viewer will contain the qualitative outputs as well as the quantitative benchmark.

| | Outputs | Benchmark |
|---|---|---|
| Scope | One test case at a time | A stats summary for each configuration |
| Main content | The prompt, and the files the skill produced, rendered inline where possible | Pass rates, timing and token usage |
| Detail | Formal Grades, a collapsed section with assertion pass/fail, if grading was run | Per-eval breakdowns and analyst observations |

The Outputs tab is where the user comments. Its Feedback textbox auto-saves during typing. Two further elements appear there from iteration 2 onward: Previous Output, a collapsed section holding the last iteration's output, and Previous Feedback, the user's earlier comments displayed below the textbox.

Navigation works through prev/next buttons or arrow keys. When the review is finished, the user clicks "Submit All Reviews", and all of the feedback is saved to `feedback.json`.